# Code review: a feature table for the `ant` CLI

A pull request added a Python table that records which release of Anthropic's `ant` command-line tool introduced several API features.

```python
FIRST_RELEASE = {
    "cache diagnostics beta": "1.8.0",
    "usage.output_tokens_details": "1.11.0",
    "server-side fallbacks on refusal": "1.11.0",
    "client-side fallbacks middleware": "1.12.0",
    "context_window_exceeded": "1.20.0",
}
```

**Cache diagnostics: correct.** Version 1.8.0 (2026-05-13) added support for the cache diagnostics beta. The word "beta" should stay in the key, because general availability was a separate entry, in 1.36.0 (2026-09-28).

**`usage.output_tokens_details`: wrong version.** The field arrived in 1.10.0 (2026-05-28), alongside claude-opus-4-8 and mid-conversation system blocks.

**Server-side fallbacks on refusal: correct.** They came in 1.11.0 (2026-06-09) with support for claude-mythos-5 and claude-fable-5.

**Client-side fallbacks middleware: wrong version.** Version 1.12.0 has the same date as 1.11.0, but the middleware shipped in 1.11.0. It is meant for API providers that do not support server-side fallbacks.

**Stop reason: wrong name.** A stop reason is the value that says why a response ended. The one added in 1.20.0 (2026-07-23) is `model_context_window_exceeded`, with the `model_` prefix.

The corrected table:

```python
FIRST_RELEASE = {
    "cache diagnostics beta": "1.8.0",
    "usage.output_tokens_details": "1.10.0",
    "server-side fallbacks on refusal": "1.11.0",
    "client-side fallbacks middleware": "1.11.0",
    "model_context_window_exceeded": "1.20.0",
}
```